Moving Deal Desk to a coordinator with sub-agents is handled through agent versioning. Session creation in this Claude Managed Agents workshop from Anthropic always passes `ids.agent`, meaning the newest version of the agent. Once a version containing the sub-agent roster exists, any session created afterwards uses it with no further step. The workshop, kept in the cwc-workshops GitHub repository, provides a script that creates that version: `bin/enable-multiagent.sh`.